**How a Skills container comes into existence**

No ID is needed to start using Agent Skills through the Claude Messages API. The opening request names its Skills and includes the code execution tool, and that request creates the container. The application learns about the new container from the reply, which supplies an identifier for reusing it across messages and a timestamp for its expiry. These values are the `id` and `expires_at` fields of the response's `container` object.